Tomás, a data analyst, submits a task at claude.ai/code and sees a notice that his setup script failed. Yet the chat is open and Claude is responding. He is unsure whether to throw the session away.

In a Claude Code cloud session, the setup script runs, if one is configured, after the repository is cloned to the virtual machine. A failure notice means that script exited with a non-zero status. Two outcomes are possible. The session may fail to start at all, or it may start without whatever the script failed to install.

Tomás is in the second case, so he can keep working in the session. He should expect that anything the script failed to install is missing. To have the script run again once he fixes the cause, he starts a new session.